An IT lead at a county health department needs someone to look after who is on the team's Claude for Government organization, who holds a seat, and how the settings are configured. Two coworkers show different labels in the **Role** field of their **Account** tabs, and she wants to know which of them can do the work.

Both can. The **Owner** role allows a person to manage the organization's users, seats, and settings. The **Primary Owner** role is the same as Owner, with a few additional safeguards. A third role, **User**, administers nothing. One caution applies to either kind of owner: the role grants administrative access only, and it does not by itself provide a seat for using Claude.